Dana approved bidding on a three-part request on Tuesday. On Thursday the customer's answers tightened a tolerance, and one part no longer looks worth bidding. Does her earlier yes still stand?

Under the intake form contract of Anthropic's claude-for-manufacturing plugin, a confirmation covers only what was shown. `bid_decision_basis` records the recommendation the estimator ruled on. If later answers arrive and re-scoring changes it, for the inquiry or for any line, three things happen. `bid_decision_state` and the changed line's `line_bid_decision` return to `draft`. `bid_decision_reset` says what changed. Gate 2, one of the four gates in Chain 1 (RFQ to quote), is asked again, naming the change. A stale yes therefore never quotes a line that has since flipped.

Had Dana declined, the decline would not reset this way. Reopening a decline is a new decision.